**Q: My admin already set the Outlook tools to Always allow, yet in Cowork I still don't get that choice. What's missing?**

Cowork has an additional condition. Users there can choose Always allow for Microsoft 365 connector tools only when the organization setting named **Allow "Always allow" for connector tools** is on. The admin's setting on an individual tool doesn't replace it, so ask your admin whether that organization setting is turned on.

Always allow means Claude may use the tool without asking anyone first. For tools such as `outlook_send_mail` or `outlook_create_event`, that covers sending email and creating calendar events with no confirmation from you.